Disjoint allow-lists do not remove a subagent's web tools, which makes the mistake easy to miss at setup. Imagine a coordinator agent that allows only `specs.example` and delegates to a researcher that allows only `papers.example`. The researcher still has `web_search` and `web_fetch`, yet the intersection of the two `allowed_domains` lists is empty. Making the researcher's list a subset of the coordinator's avoids the problem. Left as it is, every call fails with `url_not_allowed` in the Claude Managed Agents multiagent session (beta).